Letting a team know that the agent's fix for a Sentry error is ready for review is a job for the host server in the Sentry autofix quickstart. Its CLAUDE.md says plainly: "Don't give the session a Slack tool." The server both composes the wording and sends the pull request URL to Slack, and the Managed Agents session does neither. The place to add this optional notification is the `pr_opened` branch of `handleCustomTool` in the `managed-agents/sentry-autofix` directory of anthropics/claude-quickstarts.